A developer expects Claude to request several tools in one response, yet it keeps asking for one at a time. The first place to look is the message history sent back to the Claude API. Claude picks up on how earlier tool results were laid out, and a badly arranged history discourages further parallel calls. Among the common causes of lost parallel tool use, this one occurs most often: `tool_result` blocks formatted incorrectly, such as results split across separate user messages.